**Q: I turned on strict tool use expecting Claude to always call my tool, but it sometimes just replies in text. What did I get wrong?**

Strict tool use governs the shape of a call, not whether one happens. This Messages API feature makes Claude's tool inputs follow the tool's JSON Schema. What you want is forced tool use, also a Messages API feature, which makes Claude call a tool, or one specific tool, instead of answering directly.

If your real goal is a well-formed final reply, consider structured outputs: they make Claude's response itself follow a JSON schema that you give. The SDKs also offer typed structured output helpers, which build that schema from a type in your code and parse Claude's response back into the type.